Cursor pagination is how raw HTTP clients, curl included, move through Claude Admin API lists. The Admin API lives under `https://api.anthropic.com/v1/organizations/*` and manages an Anthropic organization. Each request to one of its list endpoints returns one page, so reading further pages takes further requests. The member list is an example:

```
GET /v1/organizations/users?limit=10
```

The auto-paging helpers in the SDKs, such as the Python iterator, do this repeated fetching for SDK users.